Diego, a lab technician, notices that his included usage on the lab's Claude Team plan went faster this week than last. Last week he mostly asked short questions. This week he had Claude process data files and run scripts.

The difference in tasks can explain it. His lab has Unified Claude turned on, the experience that puts chat and Claude Cowork in one conversation. Each member has a seat allowance, and according to Anthropic, tasks that run code or work with files can use more of that allowance than a quick chat does. Since Unified Claude starts everything as a chat and continues in the cloud when code or files are needed, a conversation that begins with a simple question can turn into heavier work. Diego should expect file and code tasks to draw more from his allowance than brief exchanges.